**The upload timed out: did anything land?**

A logistics company publishes its dispatch-helper plugin from a nightly job. One night the upload through the Claude Platform Plugins API ends in a dropped connection, and the script's author is tempted to loop until a success comes back.

That loop can cause damage. No Plugins API endpoint accepts an `Idempotency-Key`, so a repeated upload can store the same files twice, and a single version cannot be deleted. The right next step is to find out what the first attempt stored. This applies after a `5xx`, after a lost response, and after an error that might be the result of your own retry.

Each endpoint has its own check. For Create a plugin, you resend the create and interpret the response. For Create a version, you compare the plugin's version list with the `latest_version_id` recorded before the upload.